**Q: We deploy Managed Settings for Claude Code and also set connector permissions on Enterprise custom roles. Which one takes priority?**

Neither overrides the other. For Enterprise members using Claude Code, Managed Settings policies and custom-role connector permissions compose by most-restrictive, so a connector tool can be called without a prompt only when both allow it.

Know one exception before relying on "Always ask." In Claude Code sessions in Claude Desktop that run locally or over SSH, a role's "Always ask" grant adds no confirmation. Unless the organization-wide tool policy is also "Always ask," Claude Code's own permission mode and saved rules decide in those sessions, and a tool can run without asking.